An on-call engineer at a logistics startup keeps learning about broken stored credentials from coworkers rather than from his own alerts. He wants a page when a credential fails to refresh and a quiet log line for routine changes.

The Claude API's beta webhooks cover credentials held in vaults with four event types: `vault_credential.created`, `vault_credential.archived`, `vault_credential.deleted` and `vault_credential.refresh_failed`. The type appears in `data.type` of the `BetaWebhookEvent` payload, so the routing is a string comparison. In Python, with the payload parsed into a dict and `page_on_call` and `log` as his own functions:

```python
data = event["data"]
if data["type"] == "vault_credential.refresh_failed":
    page_on_call(data["vault_credential_id"])
elif data["type"] in (
    "vault_credential.created",
    "vault_credential.archived",
    "vault_credential.deleted",
):
    log(data["type"], data["vault_credential_id"])
```

The prefix is `vault_credential`, with an underscore. Types that begin with `vault.` describe the vault itself.